# Pre-flight checklist: before you pick an EFS bucket for a workspace

Run through these items before assigning a customer-owned bucket to a workspace in the Claude Console. They apply to Enterprise Frontier Safeguards (EFS), a beta feature whose customer-owned storage holds a workspace's Sealed Safety Data in your own cloud account. The list assumes that your Amazon S3 bucket has already passed its test.

- [ ] **You're in the right Anthropic organization.** Selecting the bucket for a workspace ties it to the organization you're in, and you should treat that tie as permanent. The Admin API carries the same risk: the first attach request that succeeds ties the bucket, its name, its KMS key and its IAM roles to the organization that owns the key or token.
- [ ] **You've decided about a customer-managed key.** The workspace can use customer-owned storage without one, although Anthropic strongly recommends it. Look at what it adds beyond the KMS key that your bucket already has.
- [ ] **You know whether an existing workspace will do.** On Claude Platform on AWS, an organization with a Legacy Zero Data Retention (ZDR) arrangement uses a new workspace. The **Enterprise Frontier Safeguards** card and the bucket are selected while that workspace is being created.
- [ ] **Traffic that you need stored hasn't started yet.** The change doesn't take effect right away, so the bucket goes in first.
- [ ] **You have a list of workspaces.** The selection is made once for each workspace that should use the bucket.

With every box ticked, open the workspace's **Data retention** page, select the **Enterprise Frontier Safeguards** card, choose your bucket under **Sealed Safety Data storage**, and save. Anyone scripting the same setting will find it in the Admin API as `inference_data_privacy.safeguards_storage`.